**Starting a Usage & Cost Admin API integration**

The Usage & Cost Admin API from Anthropic comes with two pieces of advice for anyone building on it. First, test the integration with small date ranges, meaning `starting_at` and `ending_at` values close together, before moving to longer periods. Second, consider the data retention needs of your use case for the usage and cost data that you retrieve.